A game developer installed Claude Code directly on Windows and notices that it runs shell commands through PowerShell. His teammate, on a similar PC, sees it running Bash commands, and he would like the same behavior.

The difference is Git for Windows. On native Windows it is optional but recommended, because it lets Claude Code use the Bash tool for shell commands. When Git for Windows is not installed, Claude Code uses PowerShell as the shell tool instead, which explains what he sees. Installing it from https://git-scm.com/downloads/win makes the Bash tool available to Claude Code. If he is content with PowerShell, he can leave things as they are. A third teammate who runs Claude Code inside WSL can skip the download, since WSL setups do not need Git for Windows.